**Where Claude for Word keeps your conversations**

Claude for Word is the add-in that brings Claude into Microsoft Word for Pro, Max, Team, and Enterprise plans. A conversation in it can exist in two places, and each place has its own rules.

The first place is your own browser. Chat history, the list of past conversations you see in the add-in, is saved locally in IndexedDB, a browser storage mechanism. It does not sync across devices. You can clear it from Settings at any time. It survives a reinstall of the add-in, and it also survives switching between Claude add-ins.

The second place is Anthropic's backend. When you sign in with a Claude account and connect directly to Anthropic, the add-in sends Anthropic your conversations, together with whatever Claude reads from the document and any files you attach. Clearing chat history affects only the browser copy. The messages and attachments that Anthropic keeps are not deleted by that action.

Backend data follows its own schedule. Inputs and outputs are deleted within 30 days of being received or generated, apart from the cases described in Anthropic's privacy article "How long do you store my organization's data?". After deletion, data stays cached for a number of hours so that people can still reach context in documents they recently closed.

One exception matters to administrators: if your organization has set custom data retention settings, Claude for Word does not inherit them.